An operator at a marina sent SIGKILL to the berth-booking agent's process during an outage. The developer now wants to know what was lost and whether the machine needs attention before boaters use the agent again.

A killed Claude Managed Agents (beta) self-hosted worker runs no teardown, the step that normally uploads changed memory store files and removes their directories. Memory edits that had not synced are lost. Cleanup depends on the host:

- **Long-lived host:** remove the leftover store directory under `/mnt/memory/` before the next session that attaches that store. Otherwise the worker logs `something already exists at the memory store's path` and the mount fails. First confirm that no worker is still running a session that uses the path.
- **Sandbox that serves one session and is then discarded:** no cleanup is needed.

For later stops, use SIGTERM with a grace period.